After copying an ID from a spreadsheet into the agency's web gateway, a systems administrator finds that every request to Claude for Government fails with HTTP 400. The spreadsheet had converted the ID to capital letters.

The gateway rule sets the `Anthropic-Allowed-Tenant-Ids` header, which drives Claude for Government's tenant restriction, an allowlist of tenants reachable from the network. Claude for Government returns HTTP 400 with `tenant_restriction_header_invalid` when any value in the list is not a valid tenant ID, or when the header is present but empty or holds only whitespace or commas.

A tenant ID is `umb_` followed by a lowercase UUID with dashes. The prefix is optional and whitespace around each ID is ignored, but an uppercase or mixed-case UUID is invalid. A valid header looks like this:

```text
Anthropic-Allowed-Tenant-Ids: umb_00000000-0000-4000-8000-000000000000
```